Checking the commerce-agents scheduled merchant digest is done with a fake client: `run_digest` is run against `commerce_common.testing.FakeClient`. The tests are not stored beside the script in `merchant-agent/managed-agents/scheduled-digest/`. In Anthropic's repository they sit under the `runtime-messages-api` directory instead, in the file `merchant-agent/runtime-messages-api/tests/test_scheduled_digest.py`.